**Q: Say our portfolio platform returned an account's titling but the custodian didn't. I'd expect the cell to show the value and also say the custodian is pending. Is that how the estate brief handles it?**

Not quite. In the estate-and-tax-brief skill from Anthropic's Claude for Financial Advisors plugin, the Actual titling / beneficiary cell of the comparison table carries the value and names the system that returned it. Once one system has filled the cell, it never also marks another system as pending; "— pending [system]" is reserved for a cell no system returned. Where the reporting system gives owners and their roles, as a custodian does, the cell names each owner with that role (owner, joint tenant, trustee) beside the registration, not just the account's title line.